To get close to 100 percent success at parallel tool calling from Claude's latest models, which already do well unprompted, give the model three rules. First, tool calls with no dependencies between them should all go out at the same time, such as three calls to read three files. Second, a call whose parameters come from an earlier call's result must wait and run in sequence. Third, placeholders and guessed values for missing parameters are never allowed. These rules can be wrapped in XML tags named `<use_parallel_tool_calls>` in the prompt.